Hana runs the platform team at a logistics company and is setting minimum dependency versions for two services: a Python dispatch agent and a TypeScript customer chat. Both show replies live and mark a reply as finished when its closing event comes in, even if the connection broke partway.

Both services use the Claude Agent SDK with partial message streaming, and the closing event is `message_stop`. A cut-off stream still delivers it from Claude Code v2.1.290, a version that the SDKs bundle starting at different release numbers:

| Agent SDK | Bundles Claude Code v2.1.290 or later from |
|---|---|
| TypeScript | v0.3.290 |
| Python | v0.2.164 |

Hana should require at least v0.3.290 for the chat and v0.2.164 for the dispatch agent. With an earlier Claude Code, a cut stream could end the turn without `message_stop`, leaving a reply displayed as in progress.